A lecturer checks on a long proof attempt between classes. It is still going, yet he would like to know whether something solid has already been established and where he can read it.

With the siege skill of Anthropic's math-proof plugin for Claude Code, there is a moment when this becomes available mid-run. The judge, the subagent that directs each round, may raise the run's goal to a more significant statement once the current goal is proved. When the goal is raised, the skill has the orchestrating session, the Claude session running the protocol, do two things. It tells the user, and it copies the proved result to `DIR/result-so-far.md`, where `DIR` is the run directory. The lecturer can open that file while work on the raised goal continues. `DIR` defaults to `./math-proof-run` under the current directory.